`inferenceVertexCredentialsFile` in Claude Desktop on 3P accepts any Application Default Credentials JSON format, not only service-account keys. It can point to an `authorized_user` file produced by `gcloud auth application-default login`, or to an `external_account` Workforce Identity Federation configuration. An `external_account` file needs a `credential_source` of type `file` or `url`; `executable` sources are not supported. Claude Desktop does not obtain the identity provider (IdP) token for such files, so separate tooling on the device must fetch it and write it to the configured location.